An administrator who opens the Claude Enterprise Inference hooks settings page two hours after the final failure of an AI security server outage will find no failure entries, because they clear one hour after the last failure. During the outage, no more than the 10 newest would have been visible. Each showed a time, an error type and either `webhook_error` or `relay_error` as its category, with request content and the endpoint URL always left out. The list that behaves this way is **Recent errors**.